**Q: Which credential does the reranking step of the Claude Cookbook contextual retrieval example need? I thought everything went through Anthropic.**

The reranking step goes through Cohere. In the Claude Cookbook guide "Enhancing RAG with contextual retrieval" (September 13, 2024), the function `evaluate_db_rerank` measures retrieval quality after candidates are rescored with Cohere's `rerank-english-v3.0` model. It imports the Python `cohere` package and builds its client from an environment variable:

```python
import os
import cohere

co = cohere.Client(os.getenv("COHERE_API_KEY"))
```

Before calling `evaluate_db_rerank`, make sure that the `cohere` package is available and that the `COHERE_API_KEY` environment variable holds your Cohere API key. The function then uses the `co` client for its `co.rerank` calls.